# Guide: Custom Entry or MCP Toolset Entry

A Managed Agents agent on Amazon Bedrock, managed through the `anthropic_beta_bedrock_agent` resource of the Anthropic Terraform provider, can list both `custom` and `mcp_toolset` entries under `tools`. The choice between them follows from where the tool comes from.

**If the client will run the tool, use `tools.custom`.** The entry describes one tool through four optional attributes: `name`, `description`, `input_schema` and `permission_policy`. The client then has work to do on each call, according to the permission decision that the server reaches. A decision of ask is the longest case. The client first replies with `user.tool_confirmation`, which names the event id. Only if it allowed the call does it run the tool and send `user.custom_tool_result`, using the same id.

**If the tools come from an MCP server, use `tools.mcp_toolset`.** This entry refers to a server and configures its tools through three optional attributes:

- `mcp_server_name` names the MCP server.
- `default_config` sets the default configuration for all tools from this server.
- `configs` lists per-tool configuration overrides.

```terraform
tools = [{
  mcp_toolset = {
    mcp_server_name = "tickets"
    default_config  = { permission_policy = { always_ask = {} } }
  }
}]
```

This fragment depends on another part of the resource. The value of `mcp_server_name` must match a server name from the `mcp_servers` array, so a server called `tickets` has to appear there. The name can be 1-255 characters long.